Which model's rates matter when you estimate the cost of session reviews in self-hosted Claude Managed Agents? The reviews are performed by risk detection, the feature that checks agent sessions, and every one of them calls the same model: Claude Haiku 5.5. An estimate of risk detection spend therefore starts from Claude Haiku 5.5 usage, which the inference provider configured for your server bills to you.